Armed with a blog list of money-saving tricks, a developer prepares to apply every one to a school's lunch-menu Q&A widget. The urgency comes from the district's large Claude API bill, most of which belongs to a separate grading tool.

Two principles of Claude API cost optimization argue for a pause. The levers that pay off are decided by the workload's shape, not by the list of what exists. The first move is therefore a profile of where the widget's tokens go, measured with the Usage and Cost Analytics API when the organization's access allows it, or estimated by reading the code.

Second, optimization effort follows the spend of the project in scope. The analytics reports cover the whole organization, and that blended total says little about the widget. Its own share determines how much work it deserves.